# Timeline: the life of `claude-lock.json` in the assistant-ui quickstart

In the assistant-ui × Claude Managed Agents quickstart (anthropics/claude-quickstarts), `claude-lock.json` records the IDs of the agent and environment that the app uses.

**Before it exists.** The `ant` CLI needs credentials. One `ant auth login` serves both the CLI and the SDK. With an API key instead, `ANTHROPIC_API_KEY` has to be exported, because `ant apply` does not read `.env`, and also placed in `.env` (`cp .env.example .env`) for the app.

**Creation.** `ant apply agents environments`, on `ant` 1.30 or later, creates two resources and writes their IDs to the file. The environment is a cloud one with pandas preinstalled. The agent uses opus, a spreadsheet-analyst prompt, `always_ask` for bash, and the `show_chart` custom tool. The app reads the IDs itself.

**If it is missing.** A `No agent ID` error on the first request likely means the file isn't beside `package.json`, either because the apply never ran in this directory or because it stopped partway. Rerun it and read the output.

**If it goes stale.** A 404 on the first call can mean the recorded agent was archived, which `ant apply` will report and `--force` resolves by creating a replacement. The other likely cause is an org without Managed Agents access.

**Normal use.** The agent and environment are durable and reused, so keep them. Sessions are cheap and can be archived from the sidebar or left.

**Teardown.** Archive both resources, then delete the file so the next `ant apply` creates fresh ones:

```bash
ant beta:agents archive --agent-id "$(jq -r '.resources["./agents/spreadsheet-analyst.md"].id' claude-lock.json)"
ant beta:environments archive --environment-id "$(jq -r '.resources["./environments/spreadsheet-analyst.yaml"].id' claude-lock.json)"
rm claude-lock.json
```